**Trying to add members to a Claude workspace from a script, using a key scoped to that very workspace. Why isn't it accepted?**

Workspace membership is managed at the organization level, through the Admin API, and a key confined to one workspace can't call those endpoints. That rules out workspace keys and every other key scoped to a single workspace, even when the target is the key's own workspace. On the Claude API, swap in a Console Admin API key or an access token with the `org:admin` scope, and the Admin API workspace endpoints will accept it. A personal or service account key scoped to the organization is also accepted, limited to its owner's permissions.